**Q: I usually put annotation-only imports under `TYPE_CHECKING` and branch on the Python version for newer typing features. I assume the Anthropic Python SDK is happy with both habits?**

It restricts the first and discourages the second. CLAUDE.md, the contributor guide in `anthropics/anthropic-sdk-python`, allows placing an import under `TYPE_CHECKING`, or quoting an annotation, in two situations only: a real import cycle or an optional dependency. Being used only in annotations is not one of those reasons.

For newer features, the guide prefers `typing_extensions` backports to a version gate, which is code conditioned on the Python version. Its reason is that a version gate is easy to miss when the floor, the minimum supported Python version, moves.